**Save changes, logo upload, logo removal**

**Save changes** is one of two ways an edit to a live Linked billing app (Claude Platform OAuth, beta) is stored when the owner has invoiced billing, that is, when Anthropic invoices the organization for API usage and it buys no prepaid credits. The other way is uploading or removing a logo. Either action in the Claude Console is the final step: no domain check runs, no confirmation appears, and Anthropic starts no review.